**Q: I seem to remember that the renal table in Anthropic's clinical-trial-protocol skill keeps dosing through Grade 2 creatinine elevation. True?**

True. In the template renal table of this anthropics/healthcare skill, Grade 2 creatinine elevation (1.5-3× baseline) continues at the same dose level with weekly monitoring. Grade 3 (>3-6× baseline) is held until creatinine is ≤1.5× baseline or creatinine clearance (CrCl) is ≥50 mL/min, then reduced one level. Grade 4 (>6× baseline or dialysis) means permanent discontinuation.

Two more rows base dosing on CrCl. At 30-50 mL/min the dose is reduced one level. Below 30 mL/min the action is hold or discontinue; a held dose waits until CrCl ≥30 and restarts one level lower. These values are a template for a preliminary protocol, not medical advice.